`@anthropic-ai/vertex-sdk` moves from the MIT License to the Apache License 2.0 in its own 1.0.0 release. The four other Claude TypeScript platform packages follow the same rule: `@anthropic-ai/bedrock-sdk`, `@anthropic-ai/foundry-sdk`, `@anthropic-ai/aws-sdk`, and `@anthropic-ai/google-cloud-sdk`. The switch belongs to the upgrade to Claude API version `2026-10-21` and needs no code changes. Versions before 1.0.0 remain under MIT.